A solo in-house lawyer at a startup compares a new rule with her company's policies and is told that every single requirement needs a new policy, even though she knows several already exist.

The likely cause is an empty index. The `policy-diff` skill in Anthropic's claude-for-legal regulatory-legal plugin reads its policy library index from this file:

```
~/.claude/plugins/config/claude-for-legal/regulatory-legal/CLAUDE.md
```

When the library there is empty, the skill has Claude flag every requirement as "no policy match" by default and append a note explaining that this is why each one shows as a new-policy gap. The note gives the fix: add the existing policies to the library by editing that file or by running

```
/regulatory-legal:cold-start-interview --redo
```

and then re-run the diff so the requirements can be matched against real policies.